**We turned on `OTEL_LOG_TOOL_DETAILS=1` expecting to see where our Claude Code HTTP hooks post to. The hook events are coming through fine, but I can't find a URL in any of them. Did we misconfigure something?**

That result is expected. In Claude Code's OpenTelemetry export, `OTEL_LOG_TOOL_DETAILS=1` by itself doesn't record an HTTP hook's URL. The variable adds command strings, server and tool names, and tool input to audit events, but a hook's configuration shows up in only one place, `hook_definitions`.

Getting `hook_definitions` takes a second condition: detailed beta tracing must be enabled as well. With tool details alone, you still receive `hook_registered`, `hook_execution_start` and `hook_execution_complete` as a record of hook activity, but the URL isn't there.